**Rows with no project or no tag value**

Rows with no project or no tag value are an expected part of Usage and Cost Analytics API reports by project and project tag (beta) when only some rows are affected. They come in two kinds. The first has no project ID and has no tag value either. The second has a project ID but no tag value. A report grouped by both project and project tag shows the two kinds apart.